Two things can be checked against an organization's security policies as people use supported Claude products: the prompts, and the tool calls before they run. Sending a prompt to the organization's security tool is the job of a prompt hook, while checking a tool call ahead of execution falls to a pre-tool-call hook. Together these are the two kinds of inference hooks in Claude Enterprise, both generally available as of November 5, 2026.